**Customize and Plugins in the Claude Desktop sidebar**

**Customize** or **Plugins** in the Claude Desktop sidebar opens one place for managing connectors, skills, and plugins. This configuration syncs through your claude.ai account. Cowork, the part of the Desktop app that handles longer agentic work, takes its skills, plugins, and connectors from this configuration. It doesn't take them from the `~/.claude` directory that the Claude Code CLI uses.